# Offboarding Procedure: A Contractor Leaves a Claude Platform Organization

A contractor holds the organization developer role, belongs to two project workspaces, and uses Claude Code billed through the Claude Console. A workspace is a division of a Claude Platform organization with its own members and API keys. These steps cover the contractor's last day.

1. **List the memberships.** Organization developers and organization users inherit nothing in additional workspaces, so someone added the contractor to each project workspace explicitly. The default workspace keeps no member list to edit, because access there depends on the person's organization role.

2. **Include the Claude Code workspace.** Nobody invited the contractor to it. Signing in to Claude Code with a Claude Console account added them automatically, and Claude Code minted a per-user API key for them at that moment. Keys in this workspace can't be created by hand in the Console.

3. **Don't treat a role downgrade as offboarding.** Switching the contractor to Workspace Limited Developer restricts only the Console interface, where it helps prevent accidental viewing of session content. It isn't a security control. With an API key or `ant auth login`, the contractor keeps the access of a Workspace Developer.

4. **Remove the member.** The Claude Code key stops working once its owner is removed from the Claude Code workspace or from the organization.

5. **Review workspace keys separately.** A workspace key behaves differently from a Claude Code key: it continues to work after its owner is gone.

**Warning:** Never archive the Claude Code workspace to cut off one person. Anthropic created it when the first member signed in to Claude Code with a Console account, and archiving it disables Claude Code sign-in through Console billing for the entire organization.